What happens after a contracts team edits its practice profile depends on the setting. A shift in risk posture from middle to aggressive raises the bar for the `[review]` flag and lets more vendor-friendly positions pass unflagged. A newly named escalation approver gets included by `/escalation-flagger`, by default, for the matching risk band. Cutting the liability cap fallback from 12 months to 6 months leads `/review` to treat anything over 6 months as a deviation, though deal-debrief entries already logged remain unchanged. These three cases are the examples given in `/commercial-legal:customize`, a skill of Anthropic's commercial-legal plugin in the claude-for-legal repository.